**How many routes do I need to mock to cover the individual documents inside a Managed Agents memory store?**

Two URL patterns cover all five operations of the Memories API in Claude Managed Agents. A memory is one text document inside a memory store.

On the collection URL, `/v1/memory_stores/{memory_store_id}/memories`:
- `GET` is ListMemories.
- `POST` is CreateMemory.

On the item URL, `/v1/memory_stores/{memory_store_id}/memories/{memory_id}`:
- `GET` is GetMemory.
- `POST` is UpdateMemory.
- `DELETE` is DeleteMemory.

Your mock has to tell the two `POST` calls apart by URL: without a memory ID the call creates a document at a `path`, and with an ID it changes an existing one. These endpoints are in beta under the header `anthropic-beta: agent-memory-2026-07-22`.